**Q: I'm writing a help article for Linked billing. Can someone walk me through what the customer clicks on Anthropic's approval page?**

The approval flow for Linked billing (a Claude Platform OAuth beta feature) has four screens:

1. **Select an organization:** the person picks the Claude organization to link. This screen is skipped for someone in only one Claude Platform organization.
2. **How it works:** they read that the organization pays for this usage at its own rates, then click **Continue**.
3. **Set a monthly spend limit:** they enter your app's spend cap or continue without a limit.
4. The last screen: they review what your app can do, cap included, and click **Link and authorize**.

Each screen shows your app's name and has a **Cancel** button.